**Worked example: preparing for a follow-up meeting with Otter's MCP Server**

Otter's MCP Server is the integration listed as Otter.ai in the Claude marketplace. According to that listing, it helps teams review past discussions and prepare for meetings without leaving Claude. The hypothetical case below shows how its stated capabilities fit that kind of preparation.

A project lead has a follow-up meeting tomorrow and wants to recall what the team discussed last time.

**Step 1: Find the earlier meeting.** The server provides tools to find meetings by date, participants or topics. The lead has forgotten the day, so she asks Claude for meetings on the project's topic. She could equally have named the colleagues who took part.

**Step 2: Choose what to read.** Full transcripts, summaries and action items are all accessible through the server. The lead starts with the summary to get an overview of the discussion.

**Step 3: Check the tasks.** She then asks for the action items, which she intends to raise at the follow-up.

**Step 4: Confirm a detail.** One point remains unclear to her, so she requests the full transcript and reads the relevant exchange.

The server's tool set consists of three entries: `get_user_info`, `search` and `fetch`. The listing names them but does not say which tool handles which kind of request.